Pick the same bucket under **Sealed Safety Data storage** and **Safety Case and Transcript storage** when a workspace on Enterprise Frontier Safeguards (EFS, in beta) uses both settings. A single bucket can hold the encrypted prompts, responses, and reasoning alongside the Transcripts and Safety Cases your team reads. Configured this way, it acts as both the Safety data bucket and the Case bucket, which is the layout to plan for.